Churn or retention rates, backlog or pipeline, employee headcount with revenue per employee, and customer count with revenue per customer describe the operating side of a portfolio company. Claude has two routes to these figures: asking the user, or inferring them from the data. Both the list and the instruction come from the operational KPIs of portfolio-monitoring, a skill in anthropics/financial-services.